**Worked example: tuning budgets for two workloads on Claude Opus 4.5**

A developer calls `claude-opus-4-5-20251101` through the Messages API with extended thinking, the deprecated mode in which `thinking` has type `"enabled"` and `budget_tokens` sets a token budget for reasoning before the answer. One workload answers short pricing questions. The other analyzes long, multi-step planning problems.

For the pricing questions, the developer starts at 1,024 tokens, which is both the smallest allowed budget and the suggested neighborhood for short tasks. Claude Opus 4.5 thinks at the start of every assistant turn in this mode, even when the question is trivial.

The planning workload starts at 16,000, the low end of the suggested starting range for complex tasks. Because the budget has to be smaller than `max_tokens`, the developer sets `max_tokens` above 16,000 so that the answer fits.

Next comes measurement. Each response reports its thinking usage in `usage.output_tokens_details.thinking_tokens`. Suppose some planning responses show counts far under 16,000. Nothing is wrong, since the budget is a target that Claude Opus 4.5 can stop well short of. The developer also notes that the budget caps nothing, and relies on `max_tokens` as the hard limit.

For the hardest problems, the developer tries 40,000 tokens. More budget permits more reasoning, but the gains shrink and latency grows, so the results have to justify it. A budget of 40,000 is also past 32,000 tokens, so those requests go through batch processing to avoid timeouts.